**`deployment_id` on a Claude Managed Agents session**

`deployment_id` is an optional top-level field, typed as string or null, on the session object of Claude Managed Agents (beta), the object that Create Session (`POST /v1/sessions`) returns. When the session was created from a deployment reference, the field holds the ID of that deployment. In every other case its value is null.